A product manager at a software company plans to ship an AI-written summary panel in the next release and wonders which lawyer should look at it. When this request goes through the use-case-triage skill of the ai-governance-legal plugin, part of Anthropic's claude-for-legal repository, Claude is told to flag a product counsel handoff because the use case is a new product feature involving AI. The suggested message reads: "If this use case is part of a product launch, loop in product counsel." It recommends this command, provided the product-legal plugin is installed:

```
/product-legal:launch-review
```

According to the skill, that launch review detects the AI component and routes the matter back to the ai-governance-legal plugin.